# Choosing an advisor model when Claude Fable 5.2 is involved

The advisor tool, which is in beta, pairs an executor model with an advisor model that gives it advice. The advisor must be at least as capable as the executor. That rule shapes each upgrade path.

**You are moving the executor to Claude Fable 5.2 or Claude Mythos 5.2.** Two advisors are accepted: `claude-fable-5-2` and `claude-mythos-5-2`. Any other choice, Claude Fable 5.1 and Claude Mythos 5.1 among them, returns a 400 `invalid_request_error`. Update `model` in the advisor tool definition along with the executor's model ID.

**You want to keep the executor you have.** Change only the advisor's `model` to `claude-fable-5-2`. Every executor model accepts it.

**You have conversations in progress.** The advisor's `model` lives in `tools`, so changing it is an edit to `tools`. Claude Fable 5.2 runs a prefix check that catches such edits: a request that returns earlier thinking blocks after the change gets a 400 error, unless `thinking.block_binding.prefix_mismatch_behavior` is `"drop_block"`, a setting that requires the `thinking-binding-controls-2026-08-01` value in the `anthropic-beta` header. Introduce the new advisor in new conversations.

**Your code reads what the advisor said.** A Claude Fable 5.2 advisor returns its advice encrypted. Review any code that reads the advice text before switching.

**Your agent runs on Claude Managed Agents.** The same model requirements cover an agent's advisor. When the agent's model changes to Claude Fable 5.2 or Claude Mythos 5.2, set the advisor's `model` to `claude-fable-5-2` or `claude-mythos-5-2`.